**Q: Pre-migration checklist item: we set the speed option on some calls. Anything to do before moving from Claude Opus 5.5 to Claude Opus 5.6?**

Yes, if those calls ask for fast mode with this setting:

```text
speed: "fast"
```

On Claude Opus 5.6, that setting returns an error when fast mode isn't available for the request. It's one of the changes that can break code written for Claude Opus 5.5.

Add two steps to your checklist. First, check the availability of fast mode for the Claude Opus 5.6 requests you plan to send. Second, find every request that sets `speed: "fast"` and update it as needed. Do both before you switch models.